**I assumed "Automatically approve" mode would still stop Claude before any risky email goes out through Microsoft 365. Is that safe to rely on?**

No. In "Automatically approve" mode, Microsoft 365 write actions, such as sending email or changing calendar events, can run without Claude asking you. Two things can interrupt them: an automated check that flags the action as risky, or a requirement from your organization that the action be approved. The automated check can miss risky actions, so it isn't a guarantee. To approve these actions yourself, use Manual, or set the tool's permission to "Always ask" if that option is available to you. This behavior is the same whether you connected a work or school account or a personal Microsoft account.